Buyers on a used-car marketplace ask its assistant what a given hatchback sells for this week. The assistant runs on a recent Claude Opus model and has a listings lookup, labeled "Returns vehicle price data", that gets called less often than the developer expects.

The label says what the function does and omits when it is needed. In the Claude API, a tool's `description` should be prescriptive about when to call the tool. A model sentence is "Call this when the user asks about current prices or recent events". Recent Opus models reach for tools more conservatively, and on them such trigger conditions give a measurable lift in should-call rate, meaning how often the tool is called when it ought to be.

```json
"description": "Returns vehicle price data. Call this when the user asks about current prices for a car."
```